**`claude --worktree` prints an error with a path and quits right at launch. Exit code 1. What's going on?**

That is how Claude Code behaves when it can't enter the worktree directory at startup: the error names the path it tried, and the process exits with code 1. Two situations can cause it. If you use a `WorktreeCreate` hook, meaning custom logic for creating the worktree, the hook may have printed something other than the directory it created. Compare the path in the error with what the hook actually made. The other possibility is that the directory was set up and then deleted, so check whether the named path still exists.